Multi-agent designs on the Claude API interact with prompt caching, which matches on exact prefix bytes. N parallel workers that each build a slightly different prompt over the same context write N separate cache entries, and no worker reads another's entry. When input cost dominates, two restructurings turn those writes into reads: run fewer lanes over a byte-identical shared prefix, or have one worker make N sequential passes.